A fleet-maintenance agent has a diagnostics job, `toolu_03`, that started earlier in the conversation. The agent just answered an unrelated parts lookup, received an empty response from Claude and dropped it. Now the diagnostics finish.

This is the simplest case for async tools on the Claude Messages API, the feature where slow calls are marked `status: "running"` and resolved later. Because the response was left out of `messages`, the last `user` message is still at the end. It contains nothing for `toolu_03`, so the application adds the new result to it. The same holds whether the new result is running or final. The parts result is untouched:

```json
{
  "role": "user",
  "content": [
    { "type": "tool_result", "tool_use_id": "toolu_05", "content": "Brake pads: 14 in stock" },
    { "type": "tool_result", "tool_use_id": "toolu_03", "content": "Van 7 diagnostics: coolant sensor fault" }
  ]
}
```